No more than a couple of months were needed to bring a team of 30+ people on board with Claude at Gumroad, according to founder and CEO Sahil Lavingia. The obstacle had been early reluctance among some engineers to change their Integrated Development Environment to one that supported Claude. Lavingia credited a little "Founder Mode" on his part, and Anthropic's Gumroad case study reports that every engineer eventually switched.